**Self-check: four questions on Anthropic SDK credentials and Workload Identity Federation**

Workload Identity Federation (WIF) lets a workload exchange a JWT from its identity provider for a short-lived Claude API token.

**1. A container sets both `ANTHROPIC_PROFILE` and the federation environment variables, has no API key or auth token, and builds the client with no arguments. Which is tried first?**
The explicit profile. The Anthropic SDK's order is constructor arguments; `ANTHROPIC_API_KEY` / `ANTHROPIC_AUTH_TOKEN`; an explicit `ANTHROPIC_PROFILE`; the federation variables; and last, the implicit active profile. Resolution ends at the first tier that yields a credential.

**2. How can you learn which source a running workload actually picked?**
Run the CLI command `ant auth status` inside that workload, or inspect the SDK's debug logs. Either one shows whether an API key or federation is in use.

**3. A pod on Amazon EKS, a Google Cloud workload and a pod on AKS each need an identity token. What supplies it?**
On AWS, the EKS pod can use a projected service-account token, and STS web identity tokens are the other AWS option. The Google Cloud workload gets a Google-signed identity token from the metadata server. With Microsoft Entra ID, the AKS pod can use Entra Workload ID, and Managed Identity through the Azure Instance Metadata Service (IMDS) is the other Entra option.

**4. Kubernetes replaces the projected token on disk. Must the application restart or reload anything?**
No. Each time it exchanges a token, the SDK reads the file named in `ANTHROPIC_IDENTITY_TOKEN_FILE` again, so a rotated token is used automatically. Kubernetes service-account tokens rotate well ahead of their `exp` claim.